**Q: I want my Zoom SDK signatures to expire within seconds, but there seems to be a minimum lifetime. Can I have a short-lived token anyway?**

You can, by backdating the issue time. The known-limitations reference in the Zoom plugin (partner-built, in Anthropic's knowledge-work-plugins repository) says Zoom may require `exp - iat >= 2 hours` for an SDK signature token, where `iat` is the issued-at time and `exp` is the expiry time. Its workaround is to set `iat` in the past:

```javascript
const iat = Math.floor(Date.now() / 1000) - 7200; // 2 hours ago
const exp = Math.floor(Date.now() / 1000) + 10;   // 10 seconds from now
```

The gap between the two values is then just over 2 hours, which satisfies the validity requirement, while the token itself expires 10 seconds from now.